# Limiting the cloud identity of the self-hosted Agent Proxy

An organization running Claude Code's self-hosted Agent Proxy may give the proxy an AWS or Google Cloud identity of its own. The identity is put to use through entries in the secrets file, the proxy-side file whose entries also list the hosts each one applies to.

Such an entry extends the identity's power to sessions. By default, any call the identity has permission for is open to a session on the entry's hosts, with writes and secret reads included. For that reason the provider's limits are applied before the entry is added. Four of them hold on both clouds.

**Roles.** The identity receives no Owner, Editor, or administrator-level role or policy, and no right to manage IAM.

**Compute.** In any account or project hosting the proxy, a runner, or the orchestrator, the identity may not change VMs, read disks, or deploy or run code. An account or project that holds the proxy's cloud identity or its secrets falls under the same rule, even when none of those components runs there.

**Secrets.** Read access covers the secrets the proxy reads and no others. Secret stores and other risky hosts stay out of the entry's host list.

**Blocks.** The environment variable `SELF_HOSTED_AGENT_PROXY_BLOCK_DANGEROUS_CLOUD_CALLS` is set to `all`. Where sessions need calls that `all` would stop, it takes a list of types instead.

The last limit differs in kind from the first three. Blocks are disabled until someone enables them, and they work on a best-effort basis. The dependable boundary is the set of permissions granted to the identity, so a broad role is not made safe by setting the variable to `all`.